**Timeline of an application from Claude Models on Google Cloud (Anthropic managed)**

This sequence follows an administrator who seeks Enterprise Frontier Safeguards (EFS), which is in beta and needs Anthropic's approval. The Google managed offering works differently, through the Anthropic account team.

**Opening the portal.** The Verification Portal, Anthropic's site for applying to programs, accepts sign-in from this platform only by way of the Console. The administrator goes to the Console's Grants or Programs page, clicks **Open Verification Portal** and signs in.

**Starting.** The next clicks are **Apply** on the **Enterprise Frontier Safeguards** card and then **Start application**. If a button such as **Set up organizations** or **Accept terms** stands where the application should be, the company is eligible already and skips ahead to Finish setup.

**Just after submitting.** The page should read **In review**. A message that the organization isn't eligible yet means that the portal never sent the application, and no decision will come.

**During review.** The application's page gives the expected decision time and flags anything to answer or try again. A company that plans to accept the EFS terms uses these weeks to prepare for the program requirements, which can take time to meet.

**Decision.** Anthropic sends it by email, but on this platform, as on Claude Platform on AWS, the email might not arrive, so the administrator also checks the portal. **Approved** with **Finish setup** leads on to Finish setup. **You're approved** with **Set up organizations** means that the EFS terms aren't open to the company, and **Contact support** is the step for EFS. Where Legacy zero data retention (Legacy ZDR) applies, Finish setup still offers the data retention exemption, which allows supported Covered Models (models that require data retention) under Legacy ZDR.